A developer building an automated code-migration agent notices that each turn starts more slowly than the last, because the whole conversation is uploaded on every call. She wants to send only what is new, and her team lead asks how mature that option is before they plan around it.

The feature that fits is message threads on Claude Platform. A message thread keeps a conversation on the server for a short time, so later Messages API requests carry only new messages and the previous response `id`.

The answer for the team lead: message threads are in beta, and that status holds on every supported model. Choosing `claude-opus-5-5`, `claude-sonnet-5-5` or `claude-haiku-4-5-20251001` makes no difference, since none of the supported models offers threads outside beta. Whichever model the agent uses, its requests need the beta header `message-threads-2026-08-12` along with the `thread` parameter.